**The old magnifier switch breaks a sheet music agent**

An agent transposes parts in music notation software over a remote display that cannot capture enlarged regions. In moving to the `computer_toolset_20260801` version of Claude's computer use tool, its developer writes `enable_zoom` into the entry to keep close-ups off. The Claude API answers with an `invalid_request_error`.

That parameter belongs to earlier tool versions, and the toolset entry rejects it. In the toolset, `zoom` is a member tool, one of the 17 actions Claude can call, and it captures a region of the display at full resolution. It is enabled by default, so deleting `enable_zoom` fixes the error but leaves zoom available to Claude. To withhold it, use `configs`, the per-member settings:

```json
{
  "type": "computer_toolset_20260801",
  "configs": {
    "zoom": { "enabled": false }
  }
}
```